Multi-agent systems, in which several specialized agents share a task, come with a cost warning in Anthropic's guide "Building Effective AI Agents." Their power brings proportional complexity in both architecture and operational costs, and they consume tokens rapidly. The guide says they therefore require tasks whose business value justifies the increased cost. It advises designing the system to scale effort appropriately, so that simple queries don't trigger expensive multi-agent workflows.